`cma-values.yaml` is an example of a sandbox values file, and each sandbox environment of self-hosted Claude Managed Agents on Kubernetes is upgraded with its own. After the server chart upgrade succeeds, run the following once per environment, substituting that environment's Helm release name, namespace, and values file:

```bash
helm upgrade cma kubernetes/chart --namespace cma -f cma-values.yaml --wait
```

One cluster type takes a different path: on GKE 1.36.3-gke.1767000 or later with sandboxes on the `v1alpha1` API, follow the steps for your GKE version instead.